If a subagent in your Claude Code plugin depends on a hook or an MCP server, declare that hook or server at the plugin level, for example in `hooks/hooks.json` or `.mcp.json`. The agent's own file is the wrong place, since plugin agents can't bring either one in on their own. Claude Code skips `hooks` and `mcpServers` in a plugin agent's frontmatter. Two other fields are disregarded in the same way: `permissionMode` and `initialPrompt`.